**Allow Claude to respond to guests (Claude Tag setting)**

"Allow Claude to respond to guests" is a separate Claude Tag setting for Slack channels that include Slack guests. It decides two things: whether Claude responds in such a channel at all, and what access Claude has when it does respond. The setting offers three options, named Restrict, Channel only and Allow. Claude Tag is the Slack integration in which people tag @Claude to hand it work, and it is in beta on Team and Enterprise plans.